Dmitri's status page for a translation bureau is supposed to show which model each agent runs on. His code treats the model value as text, and the page prints a jumble of braces instead of a name.

The data comes from Get Agent, the Claude API's beta Managed Agents endpoint at `GET /v1/agents/{agent_id}`. In its example response, the agent's `model` is an object rather than a string:

```json
"model": {
  "id": "claude-opus-5-5",
  "effort": {"type": "low"},
  "inference_geo": "inference_geo",
  "speed": "standard"
}
```

The model identifier sits at `model.id`, here `claude-opus-5-5`, so that is the value Dmitri displays. The object also holds `effort`, `inference_geo` and `speed`. `effort` is itself an object, so the word `low` is read from `model.effort.type`, while `speed` is the plain string `"standard"`.